**Answering Claude Code permission prompts automatically**

To grant or refuse a tool permission on a user's behalf in Claude Code, attach a hook to the moment just before the permission prompt appears. The hook returns a `decision` object whose `behavior` is `"allow"` or `"deny"`; exit code 2 isn't read as a decision here. You choose which tools it covers by matching on tool name, using the values that `PreToolUse` matchers accept. The event that provides this is `PermissionRequest`.